**Worked example: separate discovery host, custom CA and paused polling for a Claude API federation issuer**

A team runs an OIDC provider whose JWTs carry `iss` = `https://idp.internal.example.com`. That address is not public, but the provider's discovery document is served from another host whose certificate comes from a custom CA. The team wants Anthropic to trust the provider for workload identity federation.

Discovery mode without a `discovery_base` would fail here, because it needs an issuer URL that is publicly reachable over HTTPS. The team sets `discovery_base`, the field for a discovery URL that differs from `issuer_url`, and adds `ca_cert_pem`, a PEM-format CA of at most 8192 characters used to verify TLS on the JWKS (signing key set) fetch. The body for `POST /v1/organizations/federation_issuers` is:

```json
{
  "issuer_url": "https://idp.internal.example.com",
  "name": "internal-idp",
  "jwks": {
    "type": "discovery",
    "discovery_base": "https://oidc.example.com",
    "ca_cert_pem": "<PEM text of the custom CA>"
  }
}
```

Right after creation, `poll_status` may be null because polling has not started yet.

Suppose the key endpoint later goes down. Retrieving or listing the issuer shows `poll_status.consecutive_failures` counting the failed fetches since the last success, whose time stays in `last_fetched_at`. After repeated failures Anthropic's poller pauses, `jwks_polling_disabled_at` is set and `next_poll_at` is null.

To recover, the team fixes the upstream JWKS endpoint and then sends this field in a POST to the issuer update endpoint:

```json
{ "jwks_polling_disabled": false }
```

A Console session may be needed for that update when the issuer backs a rule whose scope is neither `workspace:developer` nor `workspace:inference`.